A knowledge-management lawyer with no programming background wants to read the instructions behind a contract-review feature and fears she will need a compiler. She will not: everything in the Claude for Legal repository is markdown and JSON, with no build step.

Each plugin is a self-contained practice-area bundle in its own `<plugin>/` directory, holding skills, agents, hooks and a template practice profile. A skill is a piece of domain expertise, conventions and step-by-step method, stored here:

```
<plugin>/skills/<skill>/SKILL.md
```

Claude draws on skills automatically when they are relevant, and a user can also trigger them explicitly as slash actions, such as `/commercial-legal:review`, `/privacy-legal:dsar-response` and `/litigation-legal:claim-chart`. To see how a skill works, she opens its `SKILL.md` file and reads it.